**Q: Claude Code writes a tool's output to disk once it passes 100K characters, correct?**

That was the earlier threshold. Claude Code 2.1.51 (February 24, 2026) cut it in half: tool results larger than 50K characters began being persisted to disk, where previously only results above 100K were.

The practical difference showed up for mid-sized outputs. A 70K-character result, for example, fell under the old 100K limit but exceeded the new 50K one, so from 2.1.51 it was saved to disk. The stated benefits were lower context window usage and better conversation longevity, meaning that a session could run longer before large tool outputs crowded it.